**Re-verifying the environment fingerprint**

The environment fingerprint (repo commit, lockfile hash, local patches or stubs, disabled tools, model id) is recorded with the baseline, the eval run of the unmodified Claude-powered app. It is not a one-time note. During hill-climbing it is re-verified before each round's run. A changed fingerprint means the comparison with the baseline is broken, and the required response is to take a new baseline.